Even a perfectly priced bid loses if it is non-compliant, so compliance comes ahead of price when reading an RFP, RFQ or other solicitation. Deadline, format, page limits and delivery method, the submission mechanics, are pulled out first. Mandatory qualifications follow: licenses, bonding, insurance limits, certifications and past-performance minimums. Third is the scope of work, and fourth the evaluation criteria with their weights, which show what the response should emphasize. Last come cost-carrying terms: liquidated damages, retainage, payment timing, warranty length and prevailing wage. The proposal-builder skill in Anthropic's Small Business plugin prescribes this sequence for Claude.